**Limiting what web_fetch may retrieve in Claude Managed Agents**

The `web_fetch` tool in the Claude Managed Agents beta API fetches URLs, and a configuration object called `BetaManagedAgentsWebFetchURLSourcesParams` sets which sources contribute the URLs it may fetch. The object works on the case where `web_fetch` is limited to URLs that the conversation has already shown the model. A URL can have appeared in a user message, in the result of a custom tool, or in an earlier `web_search` or `web_fetch` result. Each key of the object narrows one of those sources, and each key defaults to "all".

One combination is refused. A request that sets all three keys to "none" is rejected.

The setting for user messages has the type `BetaManagedAgentsWebFetchURLSourceUserInputParams`, which controls whether URLs in the text of user messages may be fetched. A request can give it as the string "all" or "none", or as one of two objects:

```json
{"type": "all"}
```

```json
{"type": "none"}
```

Responses use the object form.

The first object is `BetaManagedAgentsWebFetchURLSourceAll`. It means that every URL from the source may be fetched, and it is the default. The second is `BetaManagedAgentsWebFetchURLSourceNone`, which means that the source contributes no URLs that may be fetched. The type `BetaManagedAgentsWebFetchURLSourceUserInput` is always one of these two objects.